**When a request ends with an `assistant` message**

A Claude API request to Claude Opus 4.5 or Claude Haiku 4.5 can succeed without any thinking if its last message has the `assistant` role. The same request is rejected by Claude Mythos Preview and by every Claude 4.6 or later model. This pattern is called prefill. Models outside the rejecting group accept it, and the API turns thinking off for that request.